`/ai-inventory`, a skill in the ai-governance-legal plugin, stores each AI system's EU AI Act role, its risk tier and the basis for each. It deliberately contains no hardcoded role × tier → obligations table. When a user asks "what are my obligations for System X?", the skill tells Claude to do the analysis in conversation, tag it `[verify]`, and route to `/ai-governance-legal:aia-generation` for the formal impact assessment if one is needed.